**Why does class 3004 fit an attestation update? I see that number in our converter for Compliance API Security posture activities and don't know what it means.**

`3004` is the `class_uid` of Entity Management in the Open Cybersecurity Schema Framework (OCSF). Events in that class report an operation on a managed entity. In an `org_security_control_attestation_updated` activity, the managed entity is your organization's attestation for a security control, so Anthropic's OCSF 1.6.0 mapping assigns the activity to this class. The category is also fixed: `category_uid` is `3`, Identity & Access Management.

```json
{ "class_uid": 3004, "category_uid": 3 }
```

Both numbers are constants for this activity type and come from no activity field.